**Q: I've been gluing streamed chunks from Claude together by hand in Go to rebuild the response. Does the SDK have a helper for that?**

It does. The Anthropic Go SDK can build an `anthropic.Message` from stream events. Declare an empty message before the loop, then pass every event to `message.Accumulate(event)`. That call returns an error, so check it each time.

```go
// stream comes from client.Messages.NewStreaming
message := anthropic.Message{}
for stream.Next() {
	event := stream.Current()
	err := message.Accumulate(event)
	if err != nil {
		panic(err)
	}
}

if stream.Err() != nil {
	panic(stream.Err())
}
```

You can still inspect each `event` in the same loop, for example to print text while it arrives. The error from `Accumulate` and the one from `stream.Err()` are separate checks.